**Q: How do I call the approval-routing skill in the commercial-legal plugin, and what do I pass it?**

Run `/commercial-legal:escalation-flagger`, the escalation-flagger skill from anthropics/claude-for-legal, and either describe the issue or reference a review memo. A plain description looks like this:

```
/commercial-legal:escalation-flagger
The Acme MSA has uncapped liability — who approves and what do I say?
```

A memo reference looks like this:

```
/commercial-legal:escalation-flagger
Reference: acme-review-memo.md
Issue: §8.2 indemnity carveouts
```

The skill is intended for requests such as "who needs to approve this", "escalate this", "does this need GC sign-off" and "route this for approval". It also applies when another skill finds an issue that exceeds the reviewer's authority.